Curators at a museum label plugin releases however they like: `v2.0.1`, `latest`, `3 final`. All the uploads succeeded, yet the changelog page shows odd or empty numbers. The Claude Enterprise Plugins API derives `manifest_version` from the declared `version` by dropping one leading `v` or `V`, so `"v2.0.1"` reads `"2.0.1"`. The result is `null` when the remainder does not start with a digit, which covers `"latest"`. It is also `null` for more than 64 characters, or for any character other than ASCII letters, digits, `.`, `+`, and `-`, so the space in `"3 final"` rules that one out. A version whose `version` was not recorded can read `null` too. No upload is ever refused because of its `version`, and `manifest_version` is not unique, so the changelog should identify releases by their `pluginver_` IDs.